Built-in tools in Claude Managed Agents (beta) run automatically inside the session sandbox, the environment where a session executes code, file operations and bash. The client is left with custom tools only, which it handles through `agent.custom_tool_use` events. A Messages API agent loop asks more of the application: it iterates the `tool_use` content blocks, runs each tool, and loops back with `tool_result` messages.